Archiving an incompletely created workspace and making a fresh one is sometimes correct even when the Admin API response advises an update. This exception arises with customer-owned storage for Enterprise Frontier Safeguards, a Claude Platform beta, after a create request returns `workspace_created_incomplete` and its message says to update the workspace. Other organizations follow that message as written. The archive-and-recreate path is for organizations that have Legacy Zero Data Retention (ZDR).